**Which settings survive from a second folder**

Most keys written in a second folder's `.claude/settings.json` or `.claude/settings.local.json` have no effect when that folder joins a Claude Code session through `--add-dir`. Claude Code picks out two keys from those files and leaves the rest unread. Even those two are skipped in some situations, so a plugin enabled in the added folder may not load. The keys that normally do load are named `enabledPlugins` and `extraKnownMarketplaces`.